Two teams at a logistics firm ask their architect, Tomás, the same question: how should our app identify itself when it connects to a Model Context Protocol (MCP) server? The warehouse team's app only ever talks to one partner's server, and the two companies already work together. The dispatch team's app lets users connect to any server they find.

Tomás gives two answers, following MCP authorization (version 2026-07-28). The deciding question is whether client and server already have a relationship.

The warehouse app fits pre-registration, meant for an existing relationship. It can hardcode a client ID for that partner's authorization server, or let users enter credentials they registered themselves.

The dispatch app fits Client ID Metadata Documents, meant for a client and server with no prior relationship, which is the most common scenario. Its client ID is an HTTPS URL pointing to a JSON document of client metadata.